A reviewer reading a PR description should find the problem, the change and the evidence that it works, along with all new public names, parameters and options. Behavior changes, wire-level changes, breaks in hand-written API, divergence from the other SDKs and whatever couldn't be verified are called out, and the text is revised if a later commit changes the scope. Each PR carries a single logical change, large features become stacked PRs, and a superseded PR is closed with a link to its replacement. Behavior changes are ported to the other SDKs, with sibling PRs linked, or explained as language-specific. These expectations come from anthropic-sdk-rust's `CLAUDE.md`.